A write to `MEMORY.md`, the index of Claude Code's auto memory (notes Claude saves for itself across sessions), is followed by a size check. Claude Code compares the file with the two read limits, 200 lines and 25KB. Going over either limit doesn't block or undo the write, which still succeeds. Claude Code does return an error, and that error tells Claude to rewrite the index.